**`ZoomMtg.sendChat` (Zoom Meeting SDK Web Client View)**

`ZoomMtg.sendChat` sends a chat message in the Zoom Meeting SDK Web Client View, the full-page meeting experience controlled through the global `ZoomMtg` singleton. It takes an object with two keys: `message`, the text to send, and `userId`. Setting `userId` to `0` delivers the message to everyone.

```javascript
ZoomMtg.sendChat({
  message: 'Hello!',
  userId: 0  // 0 = everyone
});
```